An attorney has a research memo to write, a witness to question, and a contract back from the other side. She needs citations that check out and edits that follow house rules.

The legal sample tasks on Anthropic's Claude product overview page, shown on "Opus High," illustrate each job. For the memo, Claude researches case law, verifies all three citations against CourtListener and drafts in Word with precedent first.

For the deposition, Claude reads 187 witness-tagged documents in Everlaw and builds the chronology first, noting that the questions fall out of the timeline. It then lays out 19 questions across five topics in Excel.

For the contract, an MSA, Claude opens the company playbook from Google Drive and checks the returned version against it. It redlines four clauses in Word and flags two that the playbook doesn't cover.